Impatient with stalled responses, a data engineer named Olu set `CLAUDE_STREAM_IDLE_TIMEOUT_MS=30000` before launching Claude Code, expecting a dead connection to close after thirty seconds. Nothing changed, and no warning appeared.

The variable is the right one: it is the timeout in milliseconds before Claude Code's two streaming idle watchdogs, event-level and byte-level, close a stalled connection. An explicitly set value, though, has a minimum of `300000` (5 minutes). Claude Code silently clamps lower numbers so that extended thinking pauses and proxy buffering are absorbed. Olu's `30000` became five minutes.

A valid choice looks like this:

```bash
export CLAUDE_STREAM_IDLE_TIMEOUT_MS=600000
claude
```

Two more rules apply to the byte-level watchdog. It caps the value at 30 minutes, and if `CLAUDE_BYTE_STREAM_IDLE_TIMEOUT_MS` is set, that variable takes precedence over `CLAUDE_STREAM_IDLE_TIMEOUT_MS` for that watchdog.